The attribute condition on the Google Cloud provider for Claude Tag decides which agents' tokens are accepted (an agent is Claude's identity in one Slack channel). The exact form names one agent:

```text
assertion.sub == "<full subject>"
```

For several agents, join one comparison per agent with CEL's or operator. The prefix form admits every agent in your organization:

```text
assertion.sub.startsWith("wimse://identity.anthropic.com/org/<your organization ID>/agent/")
```

Listing exact subjects is the strongest form, and the prefix form is the minimum. With the prefix form, IAM roles can still be granted only to individual agents' `principal://` members.